**Looking up how a plugin has been shared**

Two teams at a game studio disagree about whether an add-on was ever shared, and the question lands on Felix, who looks after developer tooling. He has been searching old chat threads for an answer.

The direct route is the shares sub-resource of organization plugins in the Anthropic TypeScript SDK, which sits in the beta namespace. `client.beta.organization.plugins.shares.list` takes the plugin ID and a parameters object, and it lists that plugin's shares:

```ts
const shares = await client.beta.organization.plugins.shares.list(pluginID, { ...params });
```

The call maps to GET /v1/organizations/plugins/{plugin_id}/shares, and the return type is `BetaPluginSharesPageCursor`. Because the path contains one plugin ID, Felix repeats the call for each plugin he wants to check. In the code, `client` is the SDK client and `params` stands for the request's parameters.